**Access and oversight in the Intuit Accountant Suite plugin for Claude**

Intuit Accountant Suite is a plugin listed in the Claude marketplace on claude.com. The listing states its purpose in one sentence: "Bring your client books and firm permissions into Claude." Two things come into the conversation. The first is the client books, meaning the accounting records a firm keeps on behalf of its clients. The second is the firm's permissions, the rules that decide what a given person at the firm is allowed to see and do.

Those permissions matter when a user works for more than one client. According to the listing, a user can switch between clients within a single conversation, and the same role-based access applies throughout. Role-based access means that what a person can do is determined by the role they hold. Moving from one client's books to another's in the same conversation leaves that access the same.

The listing describes two forms of oversight over the work done through the plugin. One comes before the work: the user chooses which actions need their approval. The other comes after it: there is a full audit log of completed work. An audit log is a record of actions that can be reviewed later. Together, the approval choice and the log let the user decide in advance where their sign-off is required and then look back over the completed work.